Sending another request and executing tools are not triggered by the same set of responses in a hand-written Claude API agent loop. Another request follows when Claude has asked for a tool, when a turn was paused, and when a compaction pause occurs because you set `pause_after_compaction`. Only the first of these calls for running tools. The matching `stop_reason` values are `tool_use`, `pause_turn` and `compaction`, in that order.